Companies can reach frontier Claude models through cloud platforms, and Anthropic says that many of the world's leading companies access the models this way. Three providers fill this role, and Anthropic's Claude partners page calls them its cloud partners. The three it lists are AWS, Google Cloud, and Microsoft.